# Code review: porting a Claude API sample to Claude Models on Google Cloud (Anthropic managed)

A developer wants this Python sample to run through the team's Google Cloud project on the Anthropic managed service:

```python
import anthropic

client = anthropic.Anthropic()

message = client.messages.create(
    model="claude-opus-5-5",
    max_tokens=1024,
    messages=[{
        "role": "user",
        "content": "Hello, Claude",
    }],
)
print(message)
```

**Change the import and the constructor.** `anthropic.Anthropic()` is the Claude API client. Replace the top two statements with these, and leave the rest alone:

```python
from anthropic import AnthropicGoogleCloud

client = AnthropicGoogleCloud()
```

**Install the extra.** The setup instructions for this script should read `pip install -U "anthropic[google_cloud]"`, which installs the SDK with its Google Cloud extra.

**Keep the model ID.** `claude-opus-5-5` needs no renaming, because this service uses the same model IDs as the Claude API. If the call raises `NotFoundError` (HTTP 404 `not_found_error`), check this value before anything else. A nonexistent ID triggers that error, and so does a model that the Anthropic organization can't access.

**Drop the API key steps.** Where the sample's tutorial says to get or store an API key or to check for credit, skip it. The service has no API keys and bills through Google Cloud.

**Add no headers by hand.** Requests here should carry neither `x-api-key` nor `anthropic-workspace-id`. The new client uses a project-scoped URL in place of `https://api.anthropic.com`, puts the workspace ID in that URL, and authenticates with a Google access token in an `Authorization: Bearer` header.

**Check feature support.** A sample that relies on a feature this service doesn't support won't run even after the swap, so consult the list of unsupported features first.